When a PDF form has no fillable fields, the places where data belongs have to be determined visually and then recorded before anything is added to the document. The research-agent demo in the anthropics/claude-agent-sdk-demos repository handles the recording in the second step of the non-fillable workflow in its PDF skill's FORMS.md. That required step has two parts: first write down the form fields and their bounding boxes, then produce validation images that show those boxes. The file that holds the field descriptions and boxes is named `fields.json`.